Seeing `urn:ietf:params:oauth:client-assertion-type:jwt-bearer` in a request body to `auth.claude.com` tells you that the app authenticates with a JWT, following RFC 7523. In Claude Platform OAuth, a beta service, this applies at the token, revocation, and pushed authorization request (PAR) endpoints. The app doesn't sign the JWT itself: your own identity provider does, and your back end passes it along. This short-lived credential is the client assertion. A client secret is the alternative for confidential clients.